**Where Claude's parallel tool use is available**

Parallel tool use is Claude's ability to request several tools in one response, each as its own `tool_use` block. Its status depends on two things: which API carries the request and which platform hosts it.

Three platforms offer it through two APIs. On the Claude API, Claude Platform on AWS, and Claude Models on Google Cloud (Anthropic managed), the Messages API lists it as available and Managed Agents lists it as beta. Both cover all models.

Four other platforms offer it through the Messages API, again for all models: Amazon Bedrock, Amazon Bedrock (bedrock-runtime), Claude Models on Google Cloud (Google managed), and Microsoft Foundry. The two Google Cloud offerings fall into different groups, so check whether yours is Anthropic managed or Google managed.

| Platform | Messages API | Managed Agents |
| --- | --- | --- |
| Claude API | Available | Beta |
| Claude Platform on AWS | Available | Beta |
| Claude Models on Google Cloud (Anthropic managed) | Available | Beta |
| Amazon Bedrock | Available | Not listed |
| Amazon Bedrock (bedrock-runtime) | Available | Not listed |
| Claude Models on Google Cloud (Google managed) | Available | Not listed |
| Microsoft Foundry | Available | Not listed |

Control over the behavior also differs by API. A Messages API request gets parallel calls unless you opt out by setting `disable_parallel_tool_use: true` within `tool_choice`; it is not a top-level parameter. In Managed Agents the behavior is always on, so a design that depends on that opt-out belongs on the Messages API.